A finance analyst finds one piece of work scattered across three tools: a request by email, a template in chat, and a shared file. A summary that listed each tool separately would make him reassemble the story himself.

The digest skill in Anthropic's Enterprise Search plugin avoids that. It tells Claude to organize the digest by topic, project or theme rather than by source, and to merge related activity across sources under one heading. The skill's stated reason is that "users care about what happened, not where it happened". One of its examples:

```
## Budget Planning
- ~~email: Finance team requesting Q2 projections by Friday
- ~~chat: Todd shared template in #finance (Monday)
- ~~cloud storage: "Q2 Budget Template" shared with you (Monday)
```

Each line still names its source through a `~~` placeholder for the tool category, so the analyst can tell where an item came from.